# Questions about Claude Cowork tasks that didn't go as planned

These answers apply to Claude Cowork on accounts with the legacy layout, where **Chat** and **Cowork** are separate options. In a Cowork session, Claude works through the steps toward an outcome that you describe.

**I came back to my laptop and Claude had stopped. Why?**
If the session was local, think about what happened while you were away. A local session relies on the Claude Desktop app being open for the whole task, and it may have ended if you closed the app or the computer slept.

**Would a cloud session have stopped too?**
Sessions in the cloud go on running in the background. To see the current progress of one, open it from any device.

**The task finished, but where are my files?**
Look at the output location that Claude named when it completed the task. Also verify that Claude has the file access permissions that the work called for.

**Why did a few tasks use up so much of my limit?**
Work that takes many steps costs more usage than a quick question, so limits can arrive sooner than you expect.

**How can I use less?**
Put related pieces of work into one task, and begin a new conversation when you turn to something unrelated. You can check your usage under **Settings > Usage**, at claude.ai/settings/usage.